To get plan credit into a Claude Console organization's balance, start from the billing page on claude.ai. A Team Owner or Primary Owner finds it under Organization settings > Billing, and a Max or Ultra subscriber under Settings > Billing. The API credits section there offers "Link organization," which leads to picking an existing Console organization or creating one. After reviewing the Supplemental Credit Terms and completing the link, the monthly API credits show up in the chosen organization and can be spent.